**A mixed organization tree and members' saved instructions**

A parent organization can link several kinds of organizations, including claude.ai organizations on the Enterprise plan and Claude Console organizations. Members' saved instructions for Claude can be read for the Enterprise kind alone, one organization per call, and only for people who belong to it now. The feature still carries beta status. It is the Claude Compliance API's user preferences endpoint, `GET /v1/compliance/organizations/{org_uuid}/user_preferences`.